**Q: Need CRC port usage and team chat stats from Zoom's Dashboard. One narrow scope or two?**

Two, if you stay with the narrow classic OAuth scopes. The Zoom plugin for Claude (anthropics/knowledge-work-plugins) describes `dashboard_crc:read:admin` as "View all users' usage statistics of CRC", and its only associated API is Get CRC port usage. Chat figures come from `dashboard_im:read:admin`, described as "View all users' usage statistics of team chat messages and message types", whose only associated API is Get chat metrics. Both APIs are also listed under the broader `dashboard:read:admin` scope.